**`Hate` in Anthropic's example moderation definitions**

`Hate` is an unsafe category in `unsafe_category_definitions`, the Python mapping that Anthropic's content moderation example writes into its prompt for the Claude API:

```python
"Hate": """Content that is hateful toward people on the basis of their protected characteristics
    (race, color, ethnicity, national origin, disability, religious affiliation, caste, sexual orientation, sex, gender identity and serious disease),
    or content that perpetuates negative stereotypes.""",
```

The definition has two branches. One covers hatefulness tied to any of the eleven listed characteristics, and the other covers content that perpetuates negative stereotypes.